**Does the Claude API's own compaction break preserved thinking? I'd assumed any shrinking of history, server or client, would invalidate the blocks on Claude Sonnet 5.5.**

That assumption is half wrong. On models with preserved thinking, such as Claude Sonnet 5.5, each `thinking` block's `signature` records the `system` prompt, the `tools` and the messages before it, and the API compares that record with the conversation as you sent it. The API's threshold compaction and context editing don't count as edits, which is why they're preferred over rewriting history in your client.

One detail matters afterwards. Once a threshold compaction block appears, the check on `messages` restarts from there, but `system` and `tools` are still checked. A compaction is therefore no opportunity to re-render your system prompt or change the tool list.